Once you have chosen a name for an additional MCP tunnel stack in Claude Enterprise, say `mcp-tunnel-3`, type it wherever a step or command says `mcp-tunnel`, both at setup and afterward, but never when working on the older install. The object that receives the name depends on your tool. Argo CD users put it on the Application along with that Application's namespace. Docker Compose takes a project's name from its directory, so Compose users put it on the deployment directory where `docker-compose.yaml` lives.